"What We Shipped: Feature Updates, Tips, and Live Q&A with the Claude Code Team" is a webinar from Anthropic that can be watched on demand. Anthropic describes it as a monthly look at what the Claude Code team has shipped and at how to get the most out of Claude Code. Its featured speakers are Adam Wolff and Thariq Shihpar, both listed under Claude Code at Anthropic, and Kacie Jenkins of Claude Code Marketing at Anthropic.